The ClickUp connector for Claude, which connects AI agents to a ClickUp workspace, includes four tools for the comments, files and tags on a task. Comments have two tools, `clickup_get_task_comments` for getting them and `clickup_create_task_comment` for creating one. Files are attached to a task with `clickup_attach_task_file`, and a task is tagged with `clickup_add_tag_to_task`.